**A teammate says our company was approved for self-hosted Claude Managed Agents months ago. Must I file a request of my own too?**

That depends on whether you belong to the approved organization. When a Claude Console organization already has access to self-hosted Claude Managed Agents and you are a member of it, sign in to the Claude Console at https://platform.claude.com and switch to that organization. The switch is part of the process, so check which organization is selected after you sign in.

If you don't belong to an organization that has access, you need to request it. Requests for self-hosted Claude Managed Agents go through your Anthropic account team, so contact them.